Two builds are planned for a marina booking company's tide and harbour notice helper: a simple request-and-reply chat, and later a hosted agent. Both need current information from the internet, and the company has not picked a cloud.

Claude's web search tool, which gives Claude real-time web content, is available on every model, so the platform is what decides. The Claude API, Claude Platform on AWS and Claude Models on Google Cloud (Anthropic managed) offer web search in both the Messages API and Managed Agents, which covers both builds. For Claude Models on Google Cloud (Google managed), Microsoft Foundry (hosted on Azure) and Microsoft Foundry (hosted on Anthropic), web search is listed for the Messages API only, which covers the chat. The Google managed and Azure hosted options are also limited to the basic version, `web_search_20250305`.